# Self-Test: Grouping Dimensions in `user_cost_report`

Decide whether each statement about the legacy Claude Enterprise endpoint `GET /v1/organizations/analytics/user_cost_report` (scope `read:analytics`) is true, then read the answer.

**1. "`model` and `speed` are filled in by default."**
False. `model` (for example `claude-opus-5-5`), `speed` (`fast` or `standard`), `context_window` (`0-200k` or `200k-1M`) and `inference_geo` (`global` or `us`) are each null unless named in `group_by[]`.

**2. "Once grouped, those fields never hold null."**
False. Code execution can leave `context_window` and `model` null, and some flat fees have no model. An unset region yields a null `inference_geo`; the filter `inference_geos[]=not_available` selects those rows.

**3. "`product` follows the same opt-in rule."**
True. It needs `group_by[]=product` and can remain null for usage with no known surface. Its values include `chat`, `cowork`, `chat_cowork_unified`, `claude_code`, `office_agent`, `claude_in_chrome`, `claude_design`, `claude_meetings`, `science` and `claude-tag`, the last being Claude Tag, the Claude product in Slack. Work that Claude Security runs for the organization is `cc_security_autopatch`, and "other" holds some unattributed usage.

**4. "Filtering on `science` finds all Claude Science use."**
False. Although `science` is Claude Science, use of its plugin in chat and Cowork can be reported as `chat`, `cowork` or `chat_cowork_unified`.

**5. "`claude_tag_category` is a fixed list of five."**
False. The current Claude Tag spend categories are `dm` for direct messages with Claude, `engaged` for a person addressing Claude in a channel or thread, `proactive` for Claude responding unaddressed, `scheduled` for a scheduled routine, and `monitoring` for Claude watching a channel it was asked to monitor. More may be added over time. The field needs its own `group_by[]` entry and is null for usage that is not Claude Tag. This report leaves out Claude Tag usage in Slack channels, since it includes only cost attributed to a user account.